Switching off a Claude Code plugin that came from a marketplace takes one line in a settings file. Combine the plugin's entry name from `marketplace.json` with the marketplace's name, and set that key to `false` under `enabledPlugins`. Setting it to `true` switches the plugin on.

```json
{
  "enabledPlugins": {
    "reviewer@my-market": false
  }
}
```

The key is the plugin's id in the `<name>@<marketplace>` form, which plugins installed from a marketplace you added carry.